**What do we gain by leaving the May 2025 tool?**

*Honestly, `code_execution_20250522` does what we need, which is number crunching in Python. I have to justify the upgrade to my manager. What's the upside, and what do we lose?*

The upside is a wider set of capabilities. The legacy `code_execution_20250522` version of Claude's code execution tool handles Python and nothing else, while `code_execution_20250825` or later lets Claude run Bash commands and perform file operations in the sandboxed container. The beta header also stops being necessary.

On the Python side you lose nothing: existing Python code execution continues to work exactly as before. The cost to mention is response handling. If your application parses responses programmatically, review it, because the API replaces the old `code_execution_result` blocks with `bash_code_execution_result` and `text_editor_code_execution_*_result`.